**A "tidy up this thread" button**

Wedding photographers use a client-messaging assistant with a button that shrinks a long thread into a recap. The developer wires it to compaction, a beta feature of Claude Platform, in its on-demand form: the application decides when to ask Claude Opus 5.6 for a summary.

Two things need to be right. First, the larger `max_tokens` value goes on the particular request that asks for the summary. Set it to 16,000 or higher there, or to at least 64,000 with a streamed response when effort is `xhigh` or `max`. Claude Opus 5.6 wrote longer summaries than Claude Opus 5.5 in Anthropic's testing, so it needs the room.

Second, the button's code should handle the case where no summary comes back, instead of assuming that one always arrives.